Gate 1 in the QuickDesign skill is the plan summary that Claude emits before any paid generation, covering items such as model, references, style, script, segments and estimated cost. The skill's confirmation rules, in the quickdesign plugin of the anthropics/claude-plugins-community repository, tell Claude not to present this summary through the `AskUserQuestion` picker tool. They describe Gate 1 as intentionally "a long structured prose dump", on the grounds that the user needs to see all parameters at once and not just a 4-option subset.